**One request through the Prior Authorization Review Skill, stage by stage**

The Prior Authorization Review Skill (`prior-auth-review-skill`) is a Claude Code skill in the anthropics/healthcare GitHub repository. It helps health insurance payers review prior authorization (PA) requests sent by healthcare providers. The work runs in two stages called subskills, and each one saves its result in a "waypoint" file.

**First 3-4 minutes: Subskill 1, Intake & Assessment.**

1. The request details are collected: member, service, provider and clinical documents.
2. Provider credentials and codes are validated, and coverage policies are searched.
3. Structured clinical data is extracted from the documentation.
4. The clinical evidence is mapped to the policy criteria.
5. Medical necessity is assessed.
6. A recommendation of APPROVE, DENY or PEND is generated. The skill's README notes that in default mode the AI recommends only APPROVE or PEND and never DENY.

The consolidated result is written to `waypoints/assessment.json`, and the user is asked:

```
Ready to proceed to Subskill 2? (Y/N): ___
```

**Next 1-2 minutes: Subskill 2, Decision & Notification.**

1. The assessment from Subskill 1 is loaded.
2. The recommendation is confirmed or overridden.
3. An approval receives an authorization number, and a denial receives a rationale.
4. A notification letter to the provider is created.
5. The complete audit trail is documented.

This stage leaves two outputs: `waypoints/decision.json` and the provider letter.

Both durations are the skill's own listed figures. According to the README, the recommendations are drafts that appropriate professionals must review and confirm, and the payer organization remains fully responsible for final authorization decisions.